**How recent is what Claude Opus 4.7 knows? I saw it launched in April 2026, so I figured up to then.**

The release date and the cutoff are different things. Claude Opus 4.7 was released on April 16, 2026, but its reliable knowledge cutoff is January 2026. That term means the date through which the model's knowledge is most extensive and reliable. Anthropic also lists a training data cutoff, and for Claude Opus 4.7 it is January 2026 as well, so both dates match. If you want later knowledge from an Opus model, Claude Opus 5.6 has a reliable knowledge cutoff of October 2026.